**Decision guide: screening an agentic coding solution for legacy modernization**

Anthropic's Code Modernization Playbook tells organizations to assess critical capabilities before choosing an agentic coding solution, because those capabilities decide whether a tool can handle the complexity of real-world legacy systems. Five are named: deep codebase awareness, working with all existing tools, flexible deployment, security by design, and advanced features. The questions below apply the middle three to a candidate tool.

**Does adopting it force process changes?** The playbook says a solution must integrate with existing development workflows and toolchains. Check version control systems, testing frameworks, build tools and deployment pipelines. Each should work naturally with AI assistance and require no changes to established processes. A candidate that needs the team to rework those processes falls short of this criterion.

**Can it run in the modes the team needs?** Enterprise development teams need flexible deployment, according to the playbook. It says tools must operate effectively in terminals, integrate with IDEs (integrated development environments), or run as headless CLI (command-line interface) tools. The headless mode is the one it ties to automation scenarios.

**How do code and queries reach the model?** In the playbook's description of enterprise-grade security, they travel directly to the AI model through encrypted APIs, with no intermediary servers in between. Ask whether the candidate's route matches that description.

**Does it ask before it edits?** The playbook describes tools that work transparently, showing planned changes and requesting approval before they modify code. Confirm that the candidate does both.